**After context editing kicks in, must my stored transcript mirror whatever the API removed?**

No. The preserved-thinking prefix check on the Claude API verifies that the conversation before a replayed `thinking` block is unchanged, and it runs on the request as your client sent it. Whatever the API adds or rewrites on its own side is outside the comparison: server-side compaction, context editing, thinking clearing and the text that the API injects all leave the check passing.

That exemption covers the API's work, not yours. If your code imitates those changes by rewriting earlier messages before sending, the difference is in the request you sent, which is exactly what gets checked.